**Does the Bearer-token request for External Storage carry over to Claude Platform on AWS?**

*My script fetches an External Storage from `api.anthropic.com` with an API key. We're moving to Claude Platform on AWS, so I figured I'd keep the same call.*

The documented AWS request differs. On Claude Platform on AWS, the beta Get External Storage call goes to a regional host, is signed with AWS SigV4, and carries a workspace header:

```bash
curl https://aws-external-anthropic.$AWS_REGION.api.aws/v1/organizations/external_storage/$EXTERNAL_STORAGE_ID \
    -H 'anthropic-version: 2026-10-21' \
    -H 'anthropic-beta: efs-2026-10-01' \
    --aws-sigv4 "aws:amz:$AWS_REGION:aws-external-anthropic" \
    --user "$AWS_ACCESS_KEY_ID:$AWS_SECRET_ACCESS_KEY" \
    -H "x-amz-security-token: $AWS_SESSION_TOKEN" \
    -H "anthropic-workspace-id: $ANTHROPIC_AWS_WORKSPACE_ID"
```

Mind the ID too: there, storage whose `provider_config.type` is `aws` is identified by its bucket ARN, `arn:<partition>:s3:::<bucket_name>`.